**`docker compose start` and `helm rollback`: commands to avoid**

`docker compose start` keeps the old workspace retention value, so it's the wrong way to start sandboxes after a self-hosted Claude Managed Agents restore, when retention must be `0`. Start your workers, then run this from the terminal that started the server:

```
docker compose up --build -d
```

On Kubernetes, avoid `helm rollback`, which can raise the value again, and don't scale the dispatcher up first. Run `helm upgrade` on each sandbox chart release, which starts its dispatcher. Rerun with `--force-conflicts` if it stops on a conflict over `.spec.replicas` alone.